`thread={"type": "continue", "previous_message_id": previous_id}` adds a turn to a message thread, the beta Messages API feature that stores a conversation server-side for a short time. `previous_id` is the `id` of the previous reply, and `messages` holds only what is new since then. Both `system` and `tools` must be absent: sending either one, even as `null`, returns a 400. Use the latest response `id`, because each `id` can be continued once. In Python:

```python
reply = client.beta.messages.create(
    model="claude-opus-5-6", max_tokens=16000, cache_control={"type": "ephemeral"},
    messages=new_messages,
    thread={"type": "continue", "previous_message_id": previous_id},
    betas=["message-threads-2026-08-12"],
)
```